A link to claude.ai's custom connector form can appear even for an MCP server that has a listing in the connector directory. This happens when Claude Code was unable to check the directory while adding the server to your claude.ai account as a connector. The process goes on, and your job is to review the name and address before adding anything. The message that `claude mcp add --web` prints in this case is `Claude Code couldn't check the claude.ai connector directory`.